**Q: OnChainDiligence connector: which tools, and can any of them write?**

The public OnChainDiligence MCP connector, through which Claude reaches the service, exposes three tools, and all three are read-only according to its Claude marketplace listing:

- `inspect_payment` inspects a payment proposal.
- `get_receipt` retrieves a public signed OCD receipt, where OCD is short for OnChainDiligence.
- `verify_receipt` verifies a receipt proof.

None of the three sends a payment, since OnChainDiligence does not execute payments, custody funds or hold signing keys. One limit applies to verification: a VALID result proves receipt integrity and authenticity under the verifier contract only.